tiktok-creative-fatigue is the skill in TikTok Ads Skills by PaidSync.ai, a Claude marketplace plugin, that finds TikTok ads that are wearing out. As the listing describes it, the skill compares each ad's first half with its second half on CPM (cost per thousand impressions), CTR (destination), a click-through rate, plus frequency and cost per result. When working from exports, it also compares hook rate, measured by 2-second and 6-second views.